Months before a consultancy adopted Terraform, one of its engineers created a credential store for the firm's agents. The infrastructure manager now wants that existing store tracked by Terraform, without making a second one.

The Anthropic Terraform provider (public beta) supports importing an existing vault into its `anthropic_beta_vault` resource, which manages a vault that stores credentials for use by agents during sessions. The import identifies the vault by its vault ID, the unique identifier in the form `vlt_...`, and can be done with the `terraform import` command:

```shell
terraform import anthropic_beta_vault.example_beta_vault '<vault_id>'
```

The first argument is the resource address, made of the type `anthropic_beta_vault` and the resource's label, where `example_beta_vault` is a sample label. The second argument is the ID. He replaces the placeholder `<vault_id>` with the real ID of the firm's vault.